Handling tool calls, sending back tool results and keeping the conversation history are the developer's own tasks in a Rust program that uses tools with the Claude API. This approach is called the manual loop. It is the route for Rust because that SDK has no tool runner, the beta helper that takes over the agentic loop, error wrapping and type safety in several other SDK languages.